Proceed, Pass or Conditional proceed: these are the three calls available at the end of a private equity investment committee memo, where the Recommendation also gives key conditions or next steps. Just ahead of it, the 1-page Risk Factors part orders key risks by severity and likelihood, pairs each with mitigants and notes any deal-breaker risks. Both belong to the memo format of the ic-memo skill in the anthropics/financial-services repository from Anthropic.